Aisha, a tech lead at a real-estate agency, is writing onboarding notes for a new hire who will add virtual viewings to their React Native app. She wants to list the settings that the Zoom component is given at startup.

The Zoom plugin's Meeting SDK React Native setup guide, in the GitHub repository anthropics/knowledge-work-plugins, shows an example `config` object passed to `ZoomSDKProvider`, the component from `@zoom/meetingsdk-react-native` that wraps the app. It has four fields:

```tsx
config={{
  jwtToken: '<MEETING_SDK_JWT>',
  domain: 'zoom.us',
  enableLog: true,
  logSize: 5,
}}
```

The `jwtToken` field holds the Meeting SDK JWT, and the example shows only a placeholder for it, so a real token has to take its place. The other three carry concrete example values: `domain` is `'zoom.us'`, `enableLog` is `true`, and `logSize` is `5`. Aisha copies all four into her notes.